**I've run paid campaigns for years, and my guess is that the Hermoso plugin for Claude is only a reporting tool: it pulls numbers from my ad accounts, but I'd still build campaigns elsewhere. Is that right?**

No, reporting is only one part of what Hermoso's Claude marketplace listing describes. The listing says the plugin lets you "build and manage your own Meta, Google Ads and TikTok campaigns" from Claude. It names two other ad-related jobs as well: researching the ads already working in any market, and reporting on your own ad accounts and website analytics. The scope differs between them. Research reaches any market, while the reporting and campaign management apply to accounts and campaigns that are yours.